**I updated my Managed Agents environment, so why does my running session still have the old settings?**

I added a host to the network allowlist, but a session that started earlier behaves as though nothing changed. Did the update fail?

**Answer:** What you describe is the expected behavior of a successful update. In Claude Managed Agents (beta), an environment is a template for spinning up containers, and you modify it with a `POST` to its path:

```
POST /v1/environments/{id}
```

Changes apply only to new containers. Existing sessions keep their original config, which is why your earlier session does not see the new `allowed_hosts` entry. To check the updated settings, create a new session against the environment. The same rule means that tightening a network policy does not alter the config of sessions that already exist.